# How the growth-pulse skill measures a sales funnel

Growth-pulse is a skill in Anthropic's Small Business plugin, published in the GitHub repository anthropics/knowledge-work-plugins. It directs Claude to build a brief on a business's growth, called the pulse, from connected tools and uploaded files. HubSpot, the customer relationship management (CRM) connector that growth-pulse uses for the funnel, is described as the spine of the skill. When HubSpot is missing, funnel conversion is unavailable and the pulse leans on revenue trend instead. There is a fallback, however: a CSV export of deals from the CRM produces the same funnel views.

Funnel conversion itself comes from deals by stage, with their create and close dates. Four further measures have fixed definitions in the skill:

- **Win rate** is the number of deals closed-won divided by the number of deals resolved.
- **Cycle time** is the median number of days from create to close, counted for won deals only.
- **Stalled deals** are deals with no activity in 14+ days, or deals whose close date is in the past and that are still open.
- **Response speed** is the time from a contact's creation to the first logged activity.

Lead volume is drawn from contacts created in the period, with the source property, and lead source mix groups contacts by original source.

One warning governs the dollar amounts attached to deals. The skill says of deal value, "It is a forecast, not revenue," and instructs Claude never to present weighted pipeline as money earned.